To work with comments in Egnyte, an AI agent can call `create_comment`, `get_comment` or `list_comments`; for links, the options are `create_link`, `get_link_details` and `list_links`. Together these six make up the link and comment tools of the Egnyte MCP server, which appears in the Claude marketplace with 24 tools overall.